Keeping visibility while moving from chat to Claude Code is one question an organization faces as it expands its use of Claude, and securing agentic work that happens on a user's machine is another. Anthropic covers how to do both in an on-demand webinar about enterprise rollouts, titled "Enterprise Readiness: A CISO's Guide to Deploying Claude."